An engineering manager at a games studio is deciding whether one plugin can cover the scattered places where his team tracks work. Bugs go into Jira, specs into Confluence, code review into Bitbucket, support requests into Jira Service Management, and the art team keeps its boards in Trello. Before rolling anything out, he checks the marketplace listing for Atlassian Teamwork Graph CLI, Atlassian's plugin for Claude Code in the terminal or desktop. According to that listing, it connects Claude Code to Jira issues, Confluence pages, Bitbucket PRs, Jira Service Management, Trello, Loom, Goals, and 15+ Atlassian products. Every tool on his list is named there, along with Loom and Goals. Each developer would install the plugin and then run `/twg-setup` to authenticate with an Atlassian account.